One kind of change is explicitly classed as non-breaking in the Ruby library for the Claude API, which otherwise versions itself by SemVer (semantic versioning) conventions. The change in question is an improvement to type definitions that are not part of the runtime. Those definitions are the `*.rbi` files, which Sorbet uses, and the `*.rbs` files in the Anthropic Ruby SDK's `anthropic` gem.